**Several of my Managed Agents need the same specialist procedures. Is there something reusable I can attach to each one?**

Use Skills. In Claude Managed Agents (beta), Skills are reusable, filesystem-based expertise that you attach to an agent for domain-specific workflows. If your agents all follow, say, one support-triage procedure, a Skill is the feature meant for packaging that expertise and attaching it where it's needed.

Skills answer a different question from permission policies. A permission policy controls which tool calls can run, using `auto`, `always_ask` or `always_allow`. A Skill supplies the agent with expertise for the workflow itself.